**Where the profile credentials that Claude Code reads are stored**

If you are looking on disk for the named credential files that Claude Code can pick up, check `%APPDATA%\Anthropic` on Windows, or `~/.config/anthropic` on a Mac or Linux machine. Those paths are the defaults for the Anthropic configuration directory. Each named credential configuration file kept there is called an Anthropic profile, and the individual profile files sit in the directory's `configs/` folder. Bare mode, Claude Desktop and cloud sessions don't read them.